The `created_at.gte` and `created_at.lt` parameters bound a polling window on the Activity Feed of Anthropic's Compliance API, with `gte` as the lower bound and `lt` as the upper. Reuse each window's `lt` value as the next window's `gte` so that windows tile with no gaps or overlap. Keep `created_at.lt` at least 1 minute in the past so the window's activities are already queryable. For example, a window that follows one ending at 08:00 UTC starts with:

```bash
--data-urlencode "created_at.gte=2026-04-20T08:00:00Z"
```